A mobile developer on a language-learning app is testing a build in which the device proves itself with Apple's attestation to obtain Anthropic API access. A backend teammate also made new keys this week, and she wants to view the two kinds of activity separately.

The Claude Compliance API activity feed gives them different types. `platform_app_attest_authentication` records an attested mobile device attempting to exchange an Apple App Attest assertion for Anthropic API credentials; it describes an attempt. API keys are covered by `platform_api_key_created` when a key is created and `platform_api_key_updated` when one is updated.

To see only the device attempts, she filters `GET /v1/compliance/activities` with `activity_types[]`:

```http
GET /v1/compliance/activities?activity_types[]=platform_app_attest_authentication
```